A member's chat and Cowork activity moves to a different heading in Enterprise usage reports after the member gets access to the new unified Claude experience, the version of Claude that merges chat and Cowork into one conversation. Think of it as a new folder for the same work: counting and billing are untouched. Chats, cloud sessions, and Cowork desktop app use all land in that folder, while Claude Code and Claude in Chrome usage stays under those products. The new heading is called "Chat and Cowork unified."